Prompt-set size is the input that determines the split in `/claude-api hillclimb`, the workflow that iterates on a Claude-powered app against a fixed eval. The aim is the lightest structure that still yields a trustworthy held-out number, meaning a score from cases the transcript-reading analyzer never opened. A train/test split is the default. A small set, or a cross-case metric such as ranking, is left unsplit and its scores are labelled directional. A large set of roughly 150 or more cases may optionally add a validation slice.